A status badge for a Claude Managed Agents session needs more than one label for "idle". "Completed" fits normal completion, reported as `end_turn`. "Failed" fits a terminal failure, reported as `retries_exhausted`. "Paused at spend cap" corresponds to `budget_reached`, and "waiting on the application" corresponds to `requires_action`, which covers a tool confirmation or a custom tool result. All four values are read from `stop_reason.type` on the `session.status_idle` event.